**Knowing who cut a turn short**

Dmitri runs developer tooling for a game studio and logs Claude Code activity with hooks, which are handlers that run when a named event fires. Some turns end partway, and his logs don't show why. He has been asking teammates in chat whether they stopped the work themselves.

The `Interrupt` hook event, added in Claude Code 2.1.335 (December 3, 2026), answers the question directly. It fires when a turn is interrupted, and it says what stopped the turn: a person, another session or the system.

Dmitri attaches his logging hook to `Interrupt` and records which of the three it reports. An interruption by a teammate then looks different in his log from one caused by another session or by the system. He checks the team's installations with `claude --version`, since the event arrived in 2.1.335.